`type`, `skill_id`, and `version` make up one entry in the `skills` array of a Claude Managed Agents (beta) agent, where each entry attaches a skill (file-based domain expertise). Only `version` is marked optional. The SDKs spell these fields differently. C# and Go write `Type`, `SkillID`, and `Version`. For the identifier, Java writes `skillId` with a lowercase d, and PHP writes `skillID` with both letters capitalized.